**How to Investigate a Macroeconomic Question with Macrobond Assist**

Macrobond Assist is a Claude marketplace plugin that, according to its listing, links Claude to 290M+ licensed macroeconomic time series, meaning sequences of economic values recorded over time. The steps below follow the workflow that the listing describes.

1. **Add the plugin.** The listing is at claude.com/marketplace/plugins/macrobond-ai-datafeed-mcp and carries an "Add to Claude" link.
2. **Describe the question.** The request is written in plain language and says what is to be investigated.
3. **Let the plugin find the data.** The listing says Macrobond Assist locates the data that is relevant to the description.
4. **Read the origin.** It also shows where the data comes from.
5. **Inspect the chart.** The data is charted so that the user can confirm it is the right data before using it.
6. **Move on to analysis.** The listing presents discovery, retrieval and analysis as available directly from AI workflows.

Adding the plugin gives Claude 12 tools, which are named functions that Claude can call. In alphabetical order they are:

```
fetch_all_vintages
fetch_entities
fetch_nth_release
fetch_observation_history
fetch_series
fetch_vintage_series
get_attribute_information
get_instructions
get_revision_info
list_attribute_values
search_entities
suggest_search_phrase
```

The check in steps 4 and 5 belongs to the user. As the listing describes it, Macrobond Assist supplies the origin and the chart, and the person who asked the question decides whether the data fits.